Whether the job title involves security, legal, or compliance work, a team at a Claude Enterprise organization has two features intended for it. One stops requests in real time through a verdict from a server that the organization or its security vendor operates, and is called Inference hooks. The other fetches data such as chats, files, and activity once events have occurred, and is called the Compliance API. They differ in timing and call direction, but their intended users are the same.